**Signs that a rewritten opening message was caught**

Rewriting a conversation's first user turn invalidates any later thinking block on models with preserved thinking, such as Claude Sonnet 5.5, since the block's signature records every earlier message. The self-test of the Python probe `drop_block_probe.py` makes this edit deliberately, under the `thinking-binding-controls-2026-08-01` beta, and expects two signals. First, `input_transformations` contains a single entry whose `type` is `thinking_dropped` and whose `reason` is `prefix_binding_mismatch`. Second, on the Claude API, a diagnosis header identifies the shape of the edit as `pattern=first_message_rewritten`.